Submitting first and reading the fine print later is the plan of a developer at a warehouse-robotics company, whose fault-diagnosis assistant runs on Claude Platform. He expects Anthropic's application site to turn him away if his organization is the wrong kind.

It may not. The Verification Portal, Anthropic's site for applying to programs, can accept an application from an organization that cannot use what it asks for, whether that is Enterprise Frontier Safeguards (EFS, in beta), Enterprise Data Controls or the data retention exemption. Checking the limits is therefore step 1. He should look at whether HIPAA readiness is turned on, since an organization with it on can't get EFS. He should also report the Anthropic access programs that his organizations use to the account team or Anthropic support, because some can't be combined with EFS.